**Q: I figured fast mode was a free switch that any model takes, and that an unsupported model would quietly ignore it. Right?**

Both assumptions are wrong for Managed Agents. An agent's `model.speed` setting is either `"standard"`, which is the default, or `"fast"`. Fast mode generates output tokens significantly faster, but it comes at premium pricing. Support also varies: not all models accept `fast`, and an invalid combination of model and speed is rejected at create time, so the call to `POST /v1/agents` fails instead of producing an agent. That Claude API endpoint is in beta and requires `anthropic-beta: managed-agents-2026-04-01`. The speed mode appears inside the returned agent's model configuration:

```json
{"speed": "fast"}
```